Validation in the clinical-note-extract skill, from Anthropic's anthropics/healthcare repository, runs in the calling session rather than in the extraction workers. It is deterministic and involves no model judgment. Its first part is the span check: for every non-null field, it confirms that the `span`, the passage cited for the value, appears verbatim in the text of that note, and it attaches `span_verified`.